A business systems administrator whose company runs Infor M3 is asked which records Claude will draw from it, and whether anything will be missing.

In the data-consolidate skill of Anthropic's Claude for Manufacturing plugin, five inputs come from the ERP (NetSuite or Infor M3) by connector, meaning a live link to the system:

- item / part master
- sales orders
- production work orders
- purchase orders and suppliers
- inventory positions

For M3 there is a reference file, `shared/erp-connectors.md`, which the skill addresses as `../../shared/erp-connectors.md`. It says which M3 call fills each input and what M3 does not give. The skill instructs Claude to read it before an M3 pull. The administrator can open the same file to answer both questions: which calls are made, and where M3 leaves a gap.